A sports-league scheduling bot was prototyped against the Claude API and is now being ported to Amazon Bedrock's `bedrock-runtime`. In the prototype, a header switched on the ability to have Claude condense a long fixture-planning chat, and the developer is unsure where that opt-in goes after the move.

The feature is on-demand compaction: the application sends the conversation with `"compaction": {"type": "summarize"}` and gets back a signed `compaction` block holding a summary. On `bedrock-runtime` it is available in beta, through the InvokeModel API. There the beta value `compact-2026-09-04` is placed in the body of the request.

The port therefore calls InvokeModel and moves the beta into the body. The beta is needed both on the summarization request and on each later request that carries the signed block, so the bot's ordinary chat turns after a summary include it too.